An aquarium-care app has a helper function, `start_run(model=None)`, that copies its argument straight into the request. Calls that name a model work. Calls that rely on the default argument get HTTP 400 back.

Those calls send `model: null`, which Claude Managed Agents (beta) rejects with the error `agent_model_required`. In an `agent_with_overrides` object, which adjusts an agent's configuration for one session, `null` means "clear this field". A session always needs a model, so `model` can be replaced but never cleared. Leaving the key out inherits the model from the referenced agent version.

```python
def start_run(model=None):
    config = {"type": "agent_with_overrides", "id": agent.id}
    if model is not None:
        config["model"] = {"id": model}  # e.g. "claude-sonnet-5-6"
    return client.beta.sessions.create(
        agent=config,
        environment_id=environment.id,
    )
```

This Python version adds `model` only when the caller supplies a replacement.